A pilot review cadence is a recurring schedule for examining how an AI pilot is going, and Anthropic's Enterprise AI Transformation Guide suggests that organizations consider establishing one. The cadence it outlines has three parts. Regular stakeholder reviews come with weekly dashboards, business reviews take place monthly, and executive briefings take place quarterly. The guide offers this as part of its advice on measurement discipline.